Jack Naglieri, Panther's founder, proposed a division of labor between people and AI in Anthropic's case study: "Security teams are best served to create signals relevant to them, while Claude can be our first line of defense in judging the overall risk level." He called this pattern "very scalable and high fidelity" compared with always putting a human on the receiving end. For more sophisticated analysis, Naglieri said, Panther used Claude 3.5 Sonnet.